**`--configure-git` on the self-hosted runner**

`--configure-git` makes the Claude Code self-hosted runner write the same git identity and commit-signing config that Anthropic-hosted sessions use. Without it, the runner manages repository checkouts but sets up no git identity or credentials.

```
--configure-git
```

The alternative is to ship git config in your runner image, setting identity and push credentials yourself, for example to commit under your own bot identity. The flag itself doesn't configure push credentials, which you still provide in the image. Self-hosted environments are in public beta on Team and Enterprise plans.